Verifying an organization's IP restrictions through Anthropic's Compliance API involves two questions: which ranges are listed, and is the allowlist in force? The effective organization settings response answers the first with a list of strings such as `["10.0.0.0/8", "203.0.113.0/24"]`, found in the `string_list` row `ip_allowlist_ip_ranges`. For the second, turning the allowlist on is not enough, since one or more ranges must also be active before a value of `true` appears in `ip_allowlist_enabled`.